A simple fix suited to a new contributor earns the suggested label `good first issue` in the Claude Cookbooks repository, while an issue that won't be addressed gets `wontfix`. Feature requests and proposals share `enhancement`, docs improvements take `documentation`, and an issue that already exists takes `duplicate`. Bug reports and questions map to `bug` and `question`. These seven labels are the set Claude recommends from under the review-issue command, `.claude/commands/review-issue.md`, in anthropics/claude-cookbooks.